Materiality thresholds and settlement authority are two topics in Pillar 1 (Risk calibration) of the litigation-legal `/cold-start-interview` in-house path, from anthropics/claude-for-legal. The materiality question covers the reserve trigger, the disclosure trigger, board/audit committee and GC-only (general counsel) escalation, and a reserve memo template or disclosure checklist can be shared there as a seed document. The settlement authority question covers the dollar ladder and special carve-outs, for example structural relief requiring the board regardless of dollar amount.